Full cluster access is no help to a laundromat chain's contractor on day one of retiring the link between Claude and the machine-status service. She can stop every container, but the first task isn't hers to do.

The link is an MCP tunnel in Claude Enterprise, and the claude.ai parts of its removal need an Owner, meaning someone with the Owner or Primary Owner role. The removal starts there. The Owner opens **Organization settings > Connectors** (https://claude.ai/admin-settings/connectors) and removes each custom connector that points at the tunnel domain. If the chain created three such connectors, all three go.

Only when that step is finished does the contractor stop the tunnel stack, the software running on her cluster or host. She will need the Owner again later, to revoke the tokens and archive the tunnel.